**Q: Am I right that Anthropic's "Claude for Investing Teams" webinar goes beyond Excel and shows Claude working across several Office apps?**

Yes. The on-demand session covers how Claude works both inside and across four applications: Excel, PowerPoint, Word and Outlook. It ties this to use cases at private-markets firms, giving four as examples:

- deal screening
- going from diligence to IC (the investment committee)
- portfolio monitoring
- reporting and LP (limited partner) communications

The live walkthroughs of these kinds of workflows use Claude Cowork and the Office Agents for those four applications.